**People in our org switch models for one job, forget, and then every new chat starts on that model. Can Claude Desktop reset them each time?**

Yes. In Claude Desktop on third-party (3P), set `alwaysStartWithDefaultModel` to `true`:

```json
{
  "alwaysStartWithDefaultModel": true
}
```

Every new chat, task, and Code session then starts on the default model at its starting effort level, not on the user's last choice. With an `inferenceModels` list, the default model is the first entry. Users can still switch. If someone picks another model, or another effort level for the default model, that choice applies only to that conversation or session.